**Clearing out test-period usage numbers**

Devraj manages tools for a game studio. During setup, his team ran many throwaway sessions in Claude Desktop, and he wants those stored counts gone. He tried turning off **Report desktop usage to this organization**, but that only hides the counts and leaves what Anthropic has stored untouched.

Deletion is its own step in the Enterprise Admin Console:

1. Go to **Organization settings > Desktop 3P > Telemetry & updates**.
2. Click **Delete** next to **Stored usage data**.
3. Click **Delete usage data**.

This removes the stored Claude Desktop usage counts and the Claude Code settings download records, which note when Claude Code outside the desktop app fetched the organization's settings. Anthropic keeps a record of the deletion request itself, containing the organization's ID, the account ID of the administrator who made it, and the time.